Three internal scripts at an insurance broker pull data from Anthropic's Compliance API, and the developer who maintains them has started building a shared log file to see which calls were made and which failed.

The Compliance API already logs its own use. Each request automatically generates a `compliance_api_accessed` activity, which appears in the activity feed:

```
GET /v1/compliance/activities?activity_types[]=compliance_api_accessed
```

The record gives `request_id`, the same identifier returned in the response's request-id header, so a failure noted by a script can be matched to its entry. `request_method` is "DELETE", "GET", "POST", "PUT" or "unspecified". `status_code` is the HTTP status code, and `url` is the URL requested. `request_body` contains the serialized JSON request body; it is optional and can be null. By reading `status_code` and `actor` together, the developer sees which requests failed and who sent them.